**If our organization passes every control in Claude Enterprise's Security Center, can we say we're certified compliant?**

No. Anthropic describes Security Center as "guidance based on Anthropic's configuration best practices, not a certification or a guarantee of compliance with any law or standard." Passing the controls tells you how your Claude Enterprise security settings compare with the configuration practices that Anthropic considers best. A full set of passes does not certify the organization, and it does not guarantee that the organization meets any legal requirement or standard. Security Center is a page for seeing where your settings stand and what to adjust, and its results should be read as guidance.